**Q: I'm a paralegal and I worry about AI making up registration numbers. What does the ip-legal clearance skill do about that, and what happens when a record is missing a date?**

The `/ip-legal:clearance` skill in Anthropic's claude-for-legal repository addresses this with a bolded rule: "Do not supplement silently." Under that rule, any USPTO registration number that Claude cites has to come from the search it ran. A mark that the user mentioned in conversation must be described as user-mentioned, so it is not mistaken for a search result. Claude is told never to invent a registration and never to "fill in" a detail the record doesn't support.

For a missing date, the skill prescribes the wording. When the search returns no first-use date, Claude writes "first-use date not available from search result" and does not guess.